Suppose a team retires its MCP tunnel on Claude Platform (research preview) today but intends to provision another on the same Docker Compose host later. The teardown still has to clear `data/`, because keys and certificates are stored there. Two items can safely stay for the next provisioning, since neither carries a secret: the `config/` directory and `docker-compose.yaml`. If no new tunnel is planned, the team may remove those two as well.